**Q: How do I set up a new group for my team in Claude Enterprise, and what's the difference between the two name fields?**

Open Organization settings > Groups and click "Add group." Type a Group name. The Display name is optional: it appears in place of the group name on in-product surfaces such as the project sharing picker, and leaving it empty means the group name is shown. You can also optionally pick custom roles to assign and choose Visibility settings, which control who can discover the group, share resources with it, and see its members. Next, search for members to add, or click "Add all members" to include your entire organization. Click "Add group" once more to finish.